What should a C# client send for a custom tool call that looks unanswered in a Claude Managed Agents session (beta) but whose ID it saved earlier? Rerunning the tool is ruled out. With output on record, the client sends that output again. Otherwise it replies with an error that says the outcome isn't known. Either reply is a `BetaManagedAgentsUserCustomToolResultEventParams`; here `storedOutput` is the text saved before the first send.

```csharp
var reply = new BetaManagedAgentsUserCustomToolResultEventParams
{
    CustomToolUseID = call.ID,
    Content = [new BetaManagedAgentsTextBlock { Text = storedOutput }],
};
await client.Beta.Sessions.Events.Send(session.ID, new() { Events = [reply] });
```